Raúl, who directs a neighborhood food bank, notices that the team's AI agent does exactly what it is asked and then stops. It never suggests anything. He has started writing longer and longer task lists to keep it useful, and he wonders whether to let it pick its own objectives.

Claude Academy's course "Building Effective Human-Agent Teams" recommends setting a north star, a written goal that the team is working toward. A north star makes agents more proactive, because an agent that knows the goal can bring the team useful work that advances it.

The course attaches a firm condition: humans always set the north star. Raúl therefore shouldn't leave the choice to the agent. He and his staff decide the goal, for example filling every Saturday volunteer shift this quarter, and write it where the agent can read it.